**Latency, vision accuracy, and prompt injection in web agents**

Latency, vision accuracy, and prompt-injection risks are the general limitations listed for the computer use tool, the Claude API tool for desktop control. A developer who moves a task from the desktop into webpages meets the same three again. They carry over to the browser use tool, the client toolset declared with `browser_toolset_20260801`, where Claude reads and acts on live pages and everything a page supplies is untrusted input.